`stop_reason` is the field to check before parsing structured JSON output from the Claude API, since on Claude Opus 5.6 and Claude Sonnet 5.6 it can be `"schema_enforcement_failed"` on a 200 response. When its value is `end_turn`, the JSON is found in the last `text` block of the response. Read values from that JSON by key, because their order can vary.